**`MessageParam.builder()` is removed in the Claude API Java SDK v3**

`MessageParam.builder()` and `toBuilder()` existed in Java SDK v2, where `MessageParam` was a single class with a `role` and a `content`. Both are gone in v3 (API version `2026-10-21`), which makes `MessageParam` a union of three classes, one per role. Use `ofUser`, `ofAssistant`, or `ofSystem`:

```java
// Before
MessageParam message = MessageParam.builder()
    .role(MessageParam.Role.USER)
    .content("Hello, Claude")
    .build();

// After
MessageParam message = MessageParam.ofUser("Hello, Claude");
```

The nested `MessageParam.Content` is now the top-level `MessageContentParam`. `BetaMessageParam` changes the same way, with `Beta`-prefixed class names.